Windows and WSL managed settings in Claude Code changed in version 2.1.282 for the case where an admin policy exists but cannot be used. If a policy in HKLM or `managed-settings.json` is present but invalid or unreadable, it still keeps the user-writable locations from applying. Those locations are HKCU and, under WSL, `/etc/claude-code`.